`the work item carried no sessions token` points to one of two causes when a Claude Managed Agents (beta) self-hosted worker logs it. Either memory on self-hosted isn't enabled for your organization, or the script that spawns the sandbox didn't forward the per-session `secret` (passed as `ANTHROPIC_WORK_SECRET`). Both causes have the same result: the `secret` never reached the worker and the work item fails. The Go SDK names this error `ErrSessionMemoryNoToken`.